**Spatial transcriptomics in the scVI-Tools skill bundle**

The scVI-Tools skill bundle is a single Claude skill for deep learning-based single-cell analysis with scvi-tools and the scVerse ecosystem, and spatial transcriptomics deconvolution is one of the areas it covers. Four methods fall under that heading: DestVI, Tangram, cell2location and Stereoscope. Researchers working with spatial transcriptomics are among the people for whom the skill is particularly useful.